At an investment bank, the research desk and the deal team want different connectors and skills when they open Claude in Office. The platform engineer who supports both asks how each person can get their own set.

The answer in the claude-for-msft-365-install plugin, from Anthropic's anthropics/financial-services repository, is a bootstrap endpoint. The admin hosts this endpoint and points the Claude Office add-in at it, which provides per-user MCP servers, skills or dynamic config. The plugin has a command that builds it. First the plugin is installed; the marketplace line is needed only if it has not already been added:

```bash
claude plugin marketplace add anthropics/financial-services   # if not already added
claude plugin install claude-for-msft-365-install@claude-for-financial-services
```

Then, inside the session, she runs `/claude-for-msft-365-install:bootstrap`. Hosting the endpoint remains her task.